To target a region or workspace other than what the environment holds, set it while creating the beta SDK client for Claude Platform on AWS. Leaving the client without a workspace ID, or without a region it needs, produces an error. In Python:

```python
from anthropic import AnthropicAWS

client = AnthropicAWS(aws_region="us-west-2", workspace_id="<your-workspace-id>")
```

TypeScript and PHP call these `awsRegion` and `workspaceId`, while Go uses `AWSRegion` and `WorkspaceID`. Java pairs `.region()` with `.workspaceId()`, Rust pairs `.region()` with `.workspace_id()`, and C# has `AwsClientOptions.AwsRegion` and `AwsClientOptions.WorkspaceId`.